The Zoom plugin's Marketplace Publishing & ISV Guide says that the review period for a Zoom App Marketplace submission typically takes 2-4 weeks. In the guide's six publishing steps, this period is the third, coming after the app is submitted for review in the Marketplace portal and before the developer addresses feedback. The plugin is partner-built and sits in Anthropic's knowledge-work-plugins GitHub repository.